**Q: What are these `thinking_mismatch_allowed` entries, and can I treat their count as the total damage?**

They mark history edits that the preserved-thinking check noticed but didn't act on. You get them by sending the check's header with the `drop_block`/`error` field unset, on models where the check isn't enforced by default. That excludes the 5.6 models, Claude Fable 5.2, Claude Mythos 5.2 and, on the Claude API, Vertex and Foundry, Claude Mythos 5.1, where the header alone still gets a 400. Because the model's input doesn't change, you can log the entries in production as a record-only pass, which is worth doing before a `drop_block` replay. Treat the count as a lower bound on what `drop_block` would remove, not as the total.